`thinking.block_binding.prefix_mismatch_behavior` set to `"error"` is the basis of a test that thinking survives compaction (beta) on the Claude API. Start with a short conversation with thinking on, using a model that runs the preserved-thinking prefix check, such as Claude Fable 5.1. Compact the older turns and keep at least one turn that holds a thinking block. Then send a request with the setting at `"error"` and messages in this order: the compaction block, the kept turn, a new `user` message. The setting requires the `thinking-binding-controls-2026-08-01` header besides `compact-2026-09-04`.